`discover: true` in an `mcp_servers` entry makes a remote MCP server appear with a "Connect" button in the "Connectors" menu of the Claude Office add-ins on a third-party platform. The add-in sends the server nothing until the user selects that button. After the user signs in, every request carries `Authorization: Bearer` with the user's token, along with any `headers` in the entry. While the add-in holds that token, it connects each time it loads.

```json
{ "url": "https://mcp.example.com/mcp", "label": "Research", "discover": true }
```